Haruto maintains an internal writing assistant and is pinned to version 1.23.0 of the Anthropic TypeScript SDK. His team asks to try the newer Opus and Sonnet models, and he wants to know which upgrade brings their names into the SDK and what else his response handling should be ready for.

The release he needs is version 1.24.0, dated 2026-12-21. It added the models `claude-opus-5-6` and `claude-sonnet-5-6`. Three other additions in that release touch code that creates messages. There was a new stop reason, `schema_enforcement_failed`, which is a new value among those that tell why a response ended. Thinking titles arrived as a beta feature. Message creation also gained the error code `cmek_not_approved`. Haruto upgrades to 1.24.0 or later, uses one of the two model names, and adds cases for the new stop reason and the new error code.